The telescope at an astronomy club's remote observatory repeats exposures it has already taken. It happens after the control script loses its connection to the planning agent, catches up on past events, and runs every imaging request it finds there.

Replaying history is the right way to reconnect to a Claude Managed Agents session, but `events.list()` returns the full history, including calls that were dealt with before the drop. The client answers only the outstanding ones, using two tests. If a call already has a result in the history, it is not started. If the client's own record shows that it started the call, it is not started either. The remaining calls get answered.

The second test needs the script to note each call when it starts it, since an exposure in progress has no result yet. Sessions that use async tools have separate reconnection guidance.